`processing_status == "ended"` is a comparison that never comes out true in the Claude Ruby SDK. Message Batch statuses are returned as Symbols, and so are result types such as `:succeeded`, so a String on the right-hand side can't match. A polling loop built on the String version keeps waiting even after the batch has finished. The correct test uses the Symbol `:ended`:

```ruby
sleep 60 until client.messages.batches.retrieve(batch.id).processing_status == :ended
```

This line retrieves the batch, checks its status, and sleeps 60 seconds between checks until the status matches.